Someone new to the guided tutorials for Claude Managed Agents needs the basics first: the agent, the environment, the session, mounting files, and the streaming event loop. One tutorial covers them by having an agent repair a test suite that fails, cycling through do, observe and fix. The launch-your-agent skill's example bank marks that tutorial, CMA_iterate_fix_failing_tests, as the entry point to the set.